**Is this POST real, and who sent it?**

Gateway developer Noor exposes a public endpoint that receives notifications from several Model Context Protocol (MCP) servers. Anyone can POST to it, and she wants to discard fakes and accept only servers she knows.

Webhook mode in the MCP Events Extension (SEP-3415, created 2026-10-05, status Final) gives her two mechanisms. Against forged deliveries there is a per-subscription HMAC in the Standard Webhooks `v1,` format, which the receiver verifies before processing anything.

The HMAC secret is shared with the endpoint, so it cannot prove which server sent a delivery. Against impersonation there is asymmetric signing (`v1a,`), with the public key anchored to the server's trusted origin and not taken from the delivery. That lets Noor's gateway allowlist known servers. Asymmetric signing is optional, so she cannot expect every server to offer it.